**Decision guide: which TRES Finance skill fits an upload or a problem**

The TRES Finance plugin for Claude Code has separate skills for different upload and support situations. Match your situation to one of these cases.

**You have several on-chain wallets or exchange accounts to bring into TRES.** Use `tres-wallets-upload`. It accepts a CSV/Excel file or manual entry. You choose the wallet type and supply the inputs, which are validated and shown in an HTML preview that you can edit. Exchange credentials are collected, and creation happens in batches via the TRES MCP API.

**A document tells you to run `wallets-upload-v3`.** That name is a legacy alias found in older docs. Use the current skill ID, `tres-wallets-upload`.

**A bulk CSV of manual transactions or sub-transactions fails with missing required column errors.** Use `tres-upload-tx-header-validation`, which validates or fixes the header row. It documents the column order and the exact display-name columns, so a header such as `wallet_address` needs to read `Organizational Wallet`.

**You want to check a submitted or existing PENDING rollup rule.** Run `tres-rollup-review` on its own. It computes the rule's exact effect on sub-transactions via `subTransactionRollupRulePreview` and flags zero-match, overlap and config problems.

**You found a bug, hit an MCP issue or want a new skill.** Use `tres-request-skill-update`. It also accepts feature requests, skill improvements and positive feedback. It guides you toward a clear, actionable description and stores it via the TRES MCP so that the team can review it.